**Sandboxing improvements in Claude Code 2.1.359**

Sandboxing in Claude Code runs commands inside a restricted environment, the sandbox. Two improvements to its behavior arrived with version 2.1.359 on January 5, 2027. First, after a command has to run outside the sandbox, Claude goes back to running the following commands inside it. Second, exiting and pressing ← gained a warning that appears when a running sandboxed command will lose network access.